# Changing your mind: going back to an EFS bucket you started to retire

How easily a customer-owned Amazon S3 bucket returns to service under Enterprise Frontier Safeguards (EFS, in beta) depends on how far its retirement went and which tool built its IAM roles, the roles that give Anthropic access.

**The bucket is Draining and the roles are intact.** A bucket shows **Draining** in **Storage destinations** in the Claude Console once it's off every workspace. The bucket and Anthropic's access are meant to stay in place in this state. The status ends when you delete the storage destination or select the bucket for a workspace again. On Claude Platform on AWS, a retired bucket stays **Draining**, and you plan to keep it along with the access.

**The roles were removed with Terraform.** The removal command in the Terraform file's header, run in that file's folder with the setup region and values, takes out only the roles and their policies. The data is kept, and a later apply creates the roles again.

**The roles were removed with CloudFormation.** Deleting the stack (`anthropic-storage-<RoleDigest>`, or `anthropic-storage-<organization ID>` with fixed role names) leaves the bucket and its key, but a fresh deployment of the template won't give Anthropic access again. Contact your Anthropic account team before you select the bucket.

**In any case where roles are missing,** don't select the bucket for a workspace until they're back. The save isn't a reliable test. On Claude Platform on AWS, or when the roles have fixed names, Anthropic skips checking a **Draining** bucket before the save. The save can then succeed for a bucket that Anthropic can't write to.